**Noise floor of a pass-rate eval**

The noise floor is the approximate amount by which an eval's score moves through chance alone. For a Claude app eval scored as a pass-rate, it is about `1/sqrt(n·reps)`, where `n` is the number of cases and `reps` is the number of repetitions run per case. With 25 cases and 2 reps, the product is 50, and the noise floor comes to about ±14 points.